**Q: How can I tell which skills in Claude Code came from my claude.ai account and which are my local ones?**

Run `/skills`. Claude Code labels synced skills, meaning the ones downloaded from your claude.ai account, so that you can see their origin. The `/skills` menu lists them together under the label `claude.ai sync`, and `/context` groups them under the same label. The `/` command menu also marks them as coming from claude.ai. The labeled row in `/skills` shows the skill's full name too, which you need when a synced skill shares its name with another command. Terminal sessions sync only on Claude Code v2.1.273 or later.